**Editing a product description: correcting claims about programmatic tool calling**

A technical writer drafted this sentence for an analytics product:

> "Reports are generated with programmatic tool calling on any Claude model, under the same data arrangements as all our other Claude requests."

The feature in question lets Claude call a developer's tools from code running in a code execution container. The editor marked two problems.

*"Any Claude model."* Support is limited to select models, and it requires code execution tool version `code_execution_20260120` or later. The product uses Claude Fable 5.1, which is supported, along with Claude Fable 5.2 and Claude Fable 5, on all four platforms that offer the feature. Access is through the Messages API; Managed Agents doesn't offer programmatic tool calling. The sentence should name the model and the API.

*"The same data arrangements."* Programmatic tool calling carries its own terms, and they attach to a specific endpoint: `/v1/messages` with the `code_execution` tool. For those requests, the status is "Not eligible" for zero data retention (ZDR) and "Not eligible" for HIPAA, and container data is retained for up to 30 days. A blanket phrase could lead a reader to assume coverage that the feature lacks, when workloads that need ZDR or HIPAA coverage cannot rely on it.

The revised text reads:

> "Reports are generated with programmatic tool calling on Claude Fable 5.1 through the Messages API (`/v1/messages` with the `code_execution` tool). This feature is not eligible for zero data retention or HIPAA, and container data is retained for up to 30 days."